An operations director at a cleaning-services company is negotiating a multi-year facilities deal. She has heard the other firm may be acquired, and she asks her lawyer how they could get out, where a fight would be heard, and whether the contract could be handed to a new owner.

Three categories in the review-contract skill of Anthropic's Legal Productivity Plugin (repository anthropics/knowledge-work-plugins) address these questions. The key review points for term and termination are duration, renewal, termination for convenience, termination for cause and wind-down. For governing law and dispute resolution, they are jurisdiction, venue and arbitration vs. litigation. For assignment, they are consent requirements, change of control and exceptions; change of control is the point that bears on the rumored acquisition. The skill does not provide legal advice, so her lawyer should review its analysis.